To read data through the beta Claude Tag API, an API key needs the scope `read:claude_tag`. To change anything, it needs `write:claude_tag`. A key that is used for a request without the matching scope is turned away with a 403 response, for example a key without `write:claude_tag` attempting a change. That response carries the error code `api_key_scope_missing`.